A pharmacy wholesaler's stock-forecasting job, written in C#, ran nightly without trouble until someone changed the model to Claude 4.7. Now every call to the Claude API comes back with a 400 error, though the prompt text was never touched.

One thing to check is a leftover thinking budget in the request. Claude 4.7 and later models reject `budget_tokens` and answer with a 400 error. In the C# SDK the field is spelled `BudgetTokens`, the same as in Go, while Java and PHP call it `budgetTokens`. A text search for only the underscore spelling will miss it in this codebase.

The fix is to remove that setting and move from extended thinking to adaptive thinking, the configuration for Claude 4.6 and later models. Thinking depth is then controlled with effort.